`morning-plant-pulse`, a skill in the Claude for Manufacturing plugin, stores one record per production day, called a day record, and draws its week-over-week movers and its trend from those stored records. When no stored day records are available, the skill tells Claude to skip the week-over-week comparison. The Trend panel of the site's Operations Command Center dashboard then says there is no history yet.